**Q: Someone told me every root on a Claude Enterprise MCP tunnel needs a 90-day cushion before expiry. We're on "Your own server certificate." Does that cover us?**

It doesn't. The rule that more than 90 days must remain belongs only to the **Your own CA** certificate option. Under **Your own server certificate**, your certificate authority (CA) has to meet the general rule, which holds for every CA you provide to an MCP tunnel in Claude Enterprise: it must be within its validity period.

For example, a root with 45 days left meets the validity requirement under your option but would miss it under **Your own CA**. An expired CA no longer counts as active on the tunnel, and server certificates must be signed by an active one.